**What happens to sessions that are already running if someone archives the vault holding our `wag` credential?**

They keep calling the MCP server, just with another credential or with none. Deleting the vault has the same effect, and so does deleting or archiving the credential itself. A `wag` credential is how an agent on self-hosted Claude Managed Agents uses a workload authorization grant (beta), but removing it is not how you end that access.

When stopping an agent, leave the credential and its vault in place. Remove the MCP server's entries and toolsets from the agent and its subagents, have the authorization server refuse them and revoke their tokens, restart your servers, and revoke any other vault credential for that MCP server.